**When a classifier or a simple prompt is the better moderation tool**

Detecting one category that already has an industry-standard taxonomy, with CSAM and violence as examples, is a job for dedicated classifiers. Classifying content once, with no policy changes ahead, is easier with a plain classification prompt. In neither case is it worth building a pipeline that compiles written policy into deterministic rules and evaluates extracted fields against them. The Claude Cookbook's "Content policy enforcement with Claude" presents that compiled-rules pattern and lists both cases as poor fits for it.